Mei leads a customer support team of twelve. One new agent uses Claude far more than the rest, and Mei wants a cap on that person's spending, plus a shared one for her team. She is an ordinary user in her company's Claude organization and wonders whether team leads can arrange this themselves.

On Claude Enterprise plans, spend limits exist at three levels: Organization (the entire org), Group controls (groups with RBAC, meaning role-based access controls) and Individual (a specific user). For every one of the three, the person who sets the limit is the Primary Owner or an Owner.

Mei therefore sends her request to one of those people, asking for an individual limit on the agent and a group limit on her team. The Owner manages these settings in Organization settings → Usage. Both limits sit beneath the organization-level limit, which no user can exceed.